A developer at a travel agency runs a lead agent that hands itinerary research to helper agents. She typed "be quick" into the lead's prompt, but the helpers never received it, and she also wants to try a deadline without rewriting prompts.

The Python Claude Cookbook notebook "Multi-agent teams under latency pressure and budgets" (September 18, 2026), built on the Messages API, handles both in `run_team`. Latency pressure appends one sentence, `TIME_MATTERS`, to the lead's task and to every helper's task:

```python
time_matters = TIME_MATTERS if latency_pressure else ""
# lead:   task=question + time_matters
# helper: task=f"{args['base_instruction']}\n\n{brief}".strip() + time_matters
```

A latency budget adds no words. `TeamClock`, the team's shared clock, already carries the budget, so only the clock line changes, for example to `[elapsed 252s / 600s]`. The notebook defaults to `claude-fable-5-1`; the approach has not been fully tested on Claude Opus 5 and earlier models.